Three regional broadcasters license the same storm-bulletin writer, and each wants it hosted on a different cloud. The vendor's agent splits forecasts among helper agents and checks its plan with a second model. The vendor needs to know whether one configuration works everywhere.

Multiagent orchestration in Claude Managed Agents is in beta for all models on the Claude API, Claude Platform on AWS and Claude Models on Google Cloud (Anthropic managed).

Amazon Bedrock offers the beta too, with a narrower scope. There the agent's `multiagent` block accepts only the `coordinator` type, which delegates to subagents that the developer lists. The `multiagent_20261001` type is unavailable on Bedrock, and so are advisor models, the models that an agent consults for guidance mid-turn.

A broadcaster on Bedrock therefore gets a `coordinator` variant with no advisor. Claude Platform on AWS is a separate listing from Bedrock and does not carry this restriction.